A SaaS vendor, a hardware distributor and a services firm each need a completely different playbook, so knowing what the company does comes first. One sentence covering the product, the buyer and the sales route (direct sales, channel, marketplace, subscription) is enough, and so is a link to the latest 10-K, the Wikipedia article, the "about" page or the company website. Anthropic's privacy-legal plugin treats this as the single most important context and asks it at the start of Part 1 of its cold-start interview, the 2-3 minute segment called "What kind of privacy shop is this?"